**Postgres connection timeouts on a newly started Claude apps gateway instance**

When a fresh Claude apps gateway instance starts and its attempts to connect to PostgreSQL time out, the gateway can be told to wait longer. By default it allows `5` seconds for opening a connection, and any whole number between `1` and `60` inclusive can replace that. The field is `connect_timeout_seconds`, set under `store` in `gateway.yaml`. Check the version first: this option needs Claude Code v2.1.274 or later on the gateway server.